# Code review: a Claude Code link in the on-call runbook

The change adds a link that engineers can tap to open a prefilled Claude Code session page in the Claude app for iOS or Android.

```text
https://claude.ai/code/new?branch=main&model=claude-sonnet-5-5&prompt=Summarize+recent+commits
```

**Comment 1: missing repository (must fix).** The `branch` parameter requires `repo`, because it selects a branch of the repository that `repo` names. Add the GitHub repository as `owner/name`, which for us is `acme/web-gateway`.

**Comment 2: spaces (must fix).** Values in these links are URL-encoded, and spaces have to be `%20`. Replace each `+` in the prompt text.

**Comment 3: `prompt` is fine.** The main name for the prompt box text is `q`, and `prompt` is an accepted alias. Either one works, so no change is needed.

**Comment 4: note the version requirement.** With `model=claude-sonnet-5-5`, the session runs on that model, and the default model of the engineer who taps the link stays as it was. The parameter needs iOS app version 1.261109 or later, or Android app version 1.261118 or later. The app can still keep a person's default model, for example when their organization sets the model for them, so the runbook shouldn't promise which model runs.

**Comment 5: describe the browser case.** An engineer whose phone lacks the app lands in the browser. There the prefill parameters for claude.ai/code are read, while `branch`, `mode`, and `model` are ignored. For this link, that means neither `main` nor `claude-sonnet-5-5` is applied.

Suggested replacement:

```text
https://claude.ai/code/new?repo=acme/web-gateway&branch=main&model=claude-sonnet-5-5&prompt=Summarize%20recent%20commits
```